On his Mac, a freelance web developer tries to add a Python package for a tutorial project, and the Python he got from Homebrew refuses the install.

The runbook for the support-desk example in the GitHub repository anthropics/single-agent-loop-kit anticipates this. It notes that a bare `pip install` is refused by Homebrew's Python and by most recent Linux system Pythons. For that reason it installs the Anthropic SDK inside a virtual environment, created in the example folder `single-agent-loop-kit/examples/support-desk`:

```bash
python3 -m venv .venv
source .venv/bin/activate
pip install anthropic
```

The first line creates the environment in `.venv`, the second activates it, and the third installs the SDK. He keeps that terminal open, because the runbook later starts Claude Code from it so that the eval runs see the environment.